**How to send a JSON pushed authorization request to Claude Platform OAuth with curl**

The pushed authorization request (PAR) endpoint of Claude Platform OAuth (beta) receives the authorization parameters before the browser is involved. It takes a JSON or a form-encoded body, as the token and revocation endpoints do. This example uses JSON, so `Content-Type` says so. With form encoding, the header would be `application/x-www-form-urlencoded`.

```bash
VERIFIER=$(openssl rand -hex 32)
STATE=$(openssl rand -hex 16)
CHALLENGE=$(printf %s "$VERIFIER" | openssl dgst -sha256 -binary \
  | openssl base64 -A | tr '+/' '-_' | tr -d '=')

curl -i https://auth.claude.com/v1/oauth/par \
  -H "Content-Type: application/json" -d @- <<EOF
{
  "client_id": "$CLIENT_ID",
  "client_assertion_type": "urn:ietf:params:oauth:client-assertion-type:jwt-bearer",
  "client_assertion": "$ASSERTION",
  "response_type": "code",
  "redirect_uri": "$REDIRECT_URI",
  "scope": "billing:attribution",
  "state": "$STATE",
  "code_challenge": "$CHALLENGE",
  "code_challenge_method": "S256",
  "connection_type": "organization_shared",
  "connection_auth_target": "platform",
  "user_profile_id": "$USER_PROFILE_ID"
}
EOF
```

**Generate the one-time values.** The verifier here is 64 characters, inside the permitted 43 to 128. The challenge is its SHA-256 digest in base64url with the padding stripped. `state` is random, used once and limited to 2,048 characters. Keep it to compare on the callback.

**Authenticate.** The first three fields do this. `$ASSERTION` is a JWT from your identity provider, and `client_id` is still mandatory next to it.

**Describe the connection.** `organization_shared` means that an administrator's approval covers a whole organization. `platform` routes the connection's requests to the owner of the OAuth app. `$USER_PROFILE_ID` identifies an unarchived user profile in your own organization that stands for the customer.